Grace, a document controller, fears that AI-written defect reports will arrive in a generic layout, using words nobody on her floor says. Her crew calls the job paperwork a "traveler."

The `ncr-writeup` skill in Anthropic's Claude for Manufacturing plugin writes the nonconformance report (NCR) on the plant's or the customer's controlled template, never the house style. It reads the plant's vocabulary, sites, standards and template location from a block with this heading:

```
## Plant context
```

The plant's NCR template is captured during `onboarding`, the skill that runs when someone says "set us up." Because the vocabulary comes from that block, a plant that says "traveler" gets an NCR that says traveler. Grace's part is to see that the template is captured at setup.